**I assumed the USDC bridging skill in Circle Skills was EVM-only and browser-only. Is that the case?**

No, on both counts. The bridge-stablecoin skill in the Circle Skills plugin, listed in the Claude marketplace, builds USDC bridging for either the browser or the server. For browser wallets, it supports Solana as well as EVM. Its description also names private-key adapters and Circle Wallets adapters, along with support for bridge events. As for tooling, bridge-stablecoin builds the bridging with Circle App Kit, or with standalone Bridge Kit and CCTP. A project using Solana browser wallets and one that bridges USDC from a server both fall within its stated scope.